**Q: I built my /my-voice skill in Claude Cowork last week and thought that was it, but drafts still contain phrases I'd never use. Did I set it up wrong?**

Probably not. The first profile is only a snapshot, and your voice keeps moving, so the skill needs your feedback. Each time you edit a draft Claude wrote and think "I wouldn't say it like that," send the correction back. You can do that in two ways: tell Claude to add the rule to `/my-voice`, or just say "remember that" in the moment, and Claude writes it into the skill's memory. Over a few weeks of this, the profile tightens until the drafts barely need editing.